**True or false: whatever IAM denies through the API is also hidden in the Claude Console?**

False for Claude Platform on AWS. Some Claude Console pages bypass IAM action checks, so a principal's IAM policies are not a complete description of what it can see after signing in.

On the pages that bypass the checks, either Claude Console role, Developer or Admin, can view usage, cost, and rate limits for the whole organization, whatever the principal's IAM policies allow. Choosing the Developer role therefore doesn't hide those figures. The control you have is the sign-in permission itself, `aws-external-anthropic:AssumeConsole`, which should go only to principals who may see and act on the whole organization.